**Q: We rotated our encryption key and replaced the server API key a few days after the backup I'm about to restore. Self-hosted Claude Managed Agents, Docker Compose. What do I need to handle?**

Deal with both keys before the servers start. Because the encryption key was rotated since the backup, give the server both keys, old and new. That step applies on Kubernetes as well.

For the server API key on Docker Compose, first set `CMA_SERVER__API_KEY` to the new key in the `.env` file of the release that you're starting. Skip this and the old key works again.

Once the servers are up, redo your other changes from after the backup. Any keys that you revoked since then have to be revoked a second time.